**If my numbers come in different currencies and time zones, will business-context-currency-timezone just quietly merge them into one total?**

It is described as avoiding exactly that. According to the Claude marketplace listing for the Business Context Skills - Automations.app plugin, `business-context-currency-timezone` does its work "without silently combining incompatible metrics."

The skill's role is to specify the settings that a report depends on. These are the reporting currency, the FX (foreign exchange) source and date, the time zone and the calendar cutoffs. For figures like yours, it would spell out which currency the report uses, where the exchange rate comes from and for what date, which time zone applies and where calendar cutoffs fall.